The minimum deprecation window is the number of months, at least twelve, that a Model Context Protocol (MCP) feature must remain Deprecated. The feature's earliest removal is the first specification revision released as Current on or after that window elapses. The twelve-month minimum can be shortened only through expedited removal, for an active security risk, with Core Maintainer approval and at least ninety days between deprecation and earliest removal.